**Q: What stops a Claude subagent from looping forever if it never hands in its results?**

A turn cap. In the Claude API orchestration-mode example (Python SDK), the subagent loop is `for _ in range(MAX_SUBAGENT_TURNS):`, and if it runs out of turns the function returns the string `"(subagent hit the turn limit before finishing)"`.

The intended exit is a call to `report_findings`, a custom tool that takes a `summary` and a list of `findings`. When it appears, the loop serializes the tool input and returns it:

```python
case "report_findings":
    report = json.dumps(block.input, indent=2)
    output, is_error = "Findings recorded.", False
# after all blocks are handled:
if report is not None:
    return report
```

A subagent that finishes this way therefore yields indented JSON, while one that exhausts its turns yields the plain turn-limit message.